The `api_keys` list in the Compliance API's effective organization settings response is not limited to working keys. Deactivated Compliance Access Keys appear with `is_active: false`, which lets you review keys that previously had access. Keys that carry only the retired `read:compliance_org_settings` scope also stay in the list for audit and cleanup visibility, even though that scope no longer grants access.